**Q: Just got paged. What does the Rootly plugin for Claude give me for triage?**

Use `alert`, the part of the Rootly plugin meant for the moment a page comes in. It triages a Rootly alert, which you identify by its short ID. From that ID it pulls four things: the alert record itself, the alert's event timeline, related alerts in the same group, and any incident the alert is attached to. That lets you see what happened to the alert over time, which alerts are grouped with it, and whether it already belongs to an incident.